Chen invented his own issue tags, such as "urgent" and "looked-at", for the Model Context Protocol (MCP) SDK repository he maintains. He fixes serious bugs quickly and wants that speed to count toward the SDK's official standing.

MCP SDK repositories must use the standard issue triage labels, grouped as type (for example `bug`), status (for example `needs repro`) and priority (`P0` to `P3`, only if actionable). Two metrics of the MCP SDK tier system are computed from them. Triage response time runs from issue creation to the first label. Critical bug resolution time runs from the `P0` label to the issue's close.

Chen should replace "urgent" with `P0` on issues that meet the critical definition and label new issues promptly. For Tier 1, the limits are 2 business days for triage and 7 days for critical bugs.